A sales team lead named Oren wants to check his team's course completions. In Claude Academy he finds a promising entry in the avatar menu, clicks it, and gets a message that it isn't available for his account. He assumes the site has a bug, since the menu item was right there.

The entry is Org reports, which lists members' course enrollments, status, and dates. Everyone who is signed in to Claude Academy sees the menu item, so seeing it says nothing about access. The report opens for the Claude organization's Primary owner, Owners, and Admins, and for members whose custom role includes the Analytics permission. Members without access see the message that Org reports aren't available for their account.

Oren is a member without that permission. He can ask someone who has access for the figures, or ask about a custom role that includes Analytics.